To make sharing easier, a sysadmin at a design agency made home directories on a macOS server writable by the whole team's group. Now an editor picks a saved Claude Code conversation in Claude Desktop and it's refused.

The editor is using `/resume` in an SSH session on Amazon Bedrock. Claude Desktop checks a session file's owner and mode, and it refuses a file that another user owns or that the file's group or everyone can write. It does so when the user selects the session and again at the first message.

The fix is to keep `~/.claude` on the host writable by the SSH user alone. That precaution matters even where nothing gets refused, because Claude Desktop looks at nothing finer than owner and mode, and it checks only on a host that can tell who owns a file.